Nadia works in application security and keeps a spreadsheet of tools that can and cannot reach the company's repositories, which sit on a GitHub instance the company manages itself. She wants to know whether Anthropic's security product belongs in the "works" column.

Claude Security supports repositories on GitHub Enterprise Server (GHES), so it does. Two conditions belong in her notes. Claude Security is in public beta, and it is available for Enterprise plans. That is narrower than GHES support in Claude Code overall, which covers both Team and Enterprise plans.

Claude Security is reached at claude.ai/security. The GitHub App that an Owner creates when connecting the GHES instance through the guided setup carries permissions and webhook events that together cover Claude Security along with cloud sessions, Code Review and plugin marketplaces.